**Identifying a beta skill version in Ruby: `skver_…` IDs**

To address one version of a Skill through the beta resources of Anthropic's Ruby SDK, use the identifier that begins with `skver_`. The Unix-timestamp `version` attribute is not available for this any more, because release 1.67.0 removed it on 2026-08-27. The identifier is the `id` of an `Anthropic::Beta::Skills::BetaSkillVersion`. Code written against the old `Version*Response` classes has to move to that class and to `BetaDeletedSkillVersion`.

```ruby
skill_version.id   # "skver_…", on a BetaSkillVersion
# skill_version.version  (Unix timestamp, removed in 1.67.0)
```